**I used to switch on Claude in Chrome by typing a one-line config command in Claude Code. Now it sends me somewhere else. What happened?**

Claude Code 2.1.285 changed that command. Running

```
/config chrome=true
```

now directs you to the /config panel instead of enabling Claude in Chrome by default. The opposite command kept its behavior:

```
/config chrome=false
```

still turns Claude in Chrome off when it was on. So from 2.1.285, the one-line form works for turning the feature off, while asking to turn it on leads you to the /config panel.